Moving Claude Managed Agents tool execution from an Anthropic-run container to your own adds two pieces: an environment key, and a worker process that you operate. The way a session references its environment is unchanged, with the self-hosted environment's `env_...` ID supplied as `environment_id`, just as for cloud. For the worker you can use the CLI command `ant beta:worker poll`, or take the primary route through the SDK by calling `EnvironmentWorker.run()`.